**Long conversations and damaged responses on restricted networks**

Proxies and gateways can interfere with Claude Code in two ways that version 2.1.332 (November 25, 2026) handled better. One caps request size, which left long conversations stuck: neither new messages nor `/compact` went through, each failing with a 413. The release improved recovery from this. The other truncates or corrupts a compressed response, and for that case a readable explanation replaced the raw text users had seen before, "ZlibError fetching".